To find out whether Claude is down or badly degraded for all or most users, visit status.claude.com. The page carries real-time updates on how wide an active problem is, what impact it has, and how resolution is progressing. The disruptions confirmed there are called service incidents, meaning real technical problems with the systems behind Claude. Temporary capacity constraints caused by high demand are not shown on that page.